Eleven tools give Claude control of Microsoft PowerPoint on macOS through one marketplace extension. Four have names ending in "presentation": `create_presentation`, `open_presentation`, `save_presentation` and `close_presentation`. Five mention a slide: `add_slide`, `delete_slide`, `get_slide_content`, `set_slide_title` and `add_text_to_slide`. The remaining two are `insert_image` and `export_pdf`. Together the 11 make up the tool list of PowerPoint (By Anthropic) in the Claude marketplace.